An on-call engineer for a hotel concierge chatbot is writing a runbook. She wants two links in it: one that shows how fast the bot may call Claude, and one that shows how much the hotel group may spend. Until now, the team has passed around an old screenshot.

The Claude Console shows these Claude API limits on two separate pages:

- Rate limits, the maximum requests per minute (RPM) and tokens per minute (TPM): `https://platform.claude.com/spending/rate-limits`
- Spend limits, the maximum monthly cost of API usage: `https://platform.claude.com/spending/spend-limits`

Both URLs belong in the runbook, since each page covers one kind of limit. Links also serve better than the screenshot because limits are tied to the organization's usage tier, and an organization can move to a higher tier over time.